# Four mistaken beliefs about browser toolset safety

Each belief below concerns the browser toolset class, which is in beta in Claude's Python and TypeScript SDKs. The driver is your code that operates the browser, members are the actions Claude can call, and `confirm` is the callable that approves or refuses calls.

**"With `javascript_exec` disabled, no call from Claude can run script."** One still can. A `javascript:` URL handed to `navigate` runs in the current page regardless of that setting. Refusing those URLs is the driver's responsibility.

**"A person approves each script, so network limits are optional."** A script run through `javascript_exec` can transmit page content to any reachable address. The condition for enabling the member is egress rules that hold the browser's outbound connections to the hosts the task needs.

**"Flipping the flag is enough for uploads."** The entry `"file_upload": {"enabled": True}` in `configs` is one of four requirements. The driver class must implement `file_upload`, a `confirm` callable must be present, and so must a `file_policy` (`filePolicy` in TypeScript). Without the policy, the SDK refuses each upload that gives a path or a document ID.

**"Gating the two special members covers the risky actions."** Buying an item, sending a message and agreeing to terms have no member of their own. They look like any other `left_click` or `type`, so a name check can't single them out. Human sign-off on them means adding those members to the ones that prompt:

```python
GATED = {"javascript_exec", "file_upload", "left_click", "type"}
```

Even then, the approval applies to the page as the last state report showed it, and the page may differ by the time the click lands.